**`mimeType` and `annotations` on an MCP `Resource`**

`mimeType` and `annotations` are two optional fields of `Resource`, the Model Context Protocol (MCP) 2026-07-28 type for a known resource the server can read. `mimeType` is a string holding the resource's MIME type, if known, such as `text/markdown`. `annotations` holds an `Annotations` object for the client, which the client can use to inform how the object is used or displayed.

```ts
mimeType?: string;
annotations?: Annotations;
```